**Rule order when a person is in two synced groups**

*Q: I've assumed the most specific rule automatically wins when I route directory groups in Claude for Government. Some staff belong to both a big all-hands group and a small research group. Does order matter?*

Order does matter. In Claude for Government, Provisioning rules route synced directory groups to organizations, and the first matching rule wins. Being more specific helps a rule only if it also comes first, so add the narrower group first.

In your case, add the rule for the small research group before the rule for the all-hands group. Someone who belongs to both groups then matches the research rule and goes to that organization. With the broad group first, that person would match it first and be routed to its organization. Provisioning rules apply to groups brought in by directory sync (SCIM provisioning).